# FAQ: why a Claude Tag plugin or skill change isn't showing up in Slack

Plugins are packaged sets of skills, the reusable instructions that Claude Tag follows for a tool or process.

**We put our plugin in the organization's library on claude.ai. Why doesn't Claude use it?**
The library makes a plugin available to Claude without activating it. Someone still has to add it in Claude Tag, for example to a bundle or a single channel. This holds for Anthropic's plugins for common tools and processes and for plugins an organization adds from a skills repository, including one that packages organization-wide skills.

**An admin added it a few minutes ago, and my thread acts the same.**
A running thread holds on to the set of plugins and skills it started with. Open a new thread to get the change.

**We removed a plugin. Is it gone from ongoing threads?**
No. Removal also affects new threads only.

**I asked Claude to add a plugin, and it only replied with a proposal.**
That is the expected flow. A member may request a plugin available to the organization, in the channel itself or from the channel's Configure page, and Claude adds it only after a person in that channel selects **Confirm**.

**Members of our channel can't request plugins at all.**
Check **Channel member edits**. When it is set to **Block**, member requests aren't possible, so an admin has to add the plugin.

**Can Claude save our improved instructions as a new skill version from the thread?**
It can't. Publishing a new skill version takes place in admin settings.